Teachers buy prepaid allowances on a worksheet-generation platform and want to see how much a job has used, when it hit the ceiling, and when an administrator lifted that ceiling. The developer has been estimating cost from message lengths.

Four Claude Managed Agents events replace the estimate:

- `session.usage` is a snapshot of the session's cumulative usage and tracked list cost, which suits the spending meter.
- `session.status_idle` is emitted when the budget cap pauses the session. Idle has other causes, so check its `stop_reason`.
- `session.thread_status_idle` comes from the primary thread at that pause, even in a single-agent session.
- `session.updated` carrying `budget: null` means that the budget was removed.

Since `session.usage` is cumulative, the meter shows the newest snapshot and does not add snapshots together. The two idle events can describe the same pause, so one banner is enough.